The legal-response skill in Anthropic's legal plugin states that a subpoena or legal process response "ALWAYS requires counsel review" and that templates are starting points only. Beyond that standing rule, it lists four further escalation triggers for this category, meaning conditions that rule out a templated response: privilege issues have been identified, third-party data is involved, there are cross-border production issues, or the timeline is unreasonable.